An operations analyst scrolls through a new customer's transactions and sees outside addresses with no names attached. She wants them all gathered in one file so that she can work out who is behind each.

Step 6 of the `tres-onboarding` skill, in the TRES Finance plugin for Claude Code, is called Export Unidentified Addresses. Claude invokes the `tres-export-3rd-party-contacts` skill, which extracts all unidentified external addresses from the entity's transactions and exports them as an XLSX workbook.

The naming is her job. She needs to review the workbook and label each address with who it belongs to. Once she has done that, the labeled file goes back into TRES Finance as contacts in Step 7, Import Contacts.